# Questions users ask about Claude Desktop on 3P

These answers apply to Claude Desktop on third-party (3P), where an organization routes Claude Desktop's model inference through a provider it has configured.

**Can Claude look through my earlier work?**
Yes, starting with Claude Desktop 19.56994.0. Claude can search your previous chats and tasks on the device. The material it reads becomes part of the current conversation, and that conversation is sent to your organization's inference provider.

**Where is Memory kept?**
On your device. It is not stored on Anthropic infrastructure.

**Why don't I get nightly summaries in Chat?**
Nightly summary generation is not available in Chat on 3P.

**A coworker sees "Skip all approvals" in the Claude tab. What makes it appear?**
Two conditions apply. The app must be Claude Desktop 20.3155.0 or later, and an administrator must set `skipApprovalsEnabled` to `true`. A task in the Claude tab then offers the mode.

**What can I connect Claude to?**
There are connectors for Microsoft 365 and GitHub. MCP (Model Context Protocol) is supported in both local and remote form. You can extend the app with skills, plugins and hooks, and plugin marketplaces are available.

**What is there for programming?**
Code itself, Auto mode in Code, Fast mode in Code, remote Code sessions over SSH, and the iOS Simulator. As with other 3P features, some have limits or need setup.